Path patterns are counted, never quoted, in the Activity Feed's record of a Claude Tag domain entry. If an entry goes from two patterns to three, successive rule events show the number rising. If one of two patterns is merely rewritten, the number stays at 2 and the edit is invisible. The field that carries this number is `path_pattern_count`, found on `ccr_agent_proxy_rule_created` and `ccr_agent_proxy_rule_updated`. The Claude Tag API has beta status and is offered solely to Claude Enterprise organizations.